**Lecture notes: designing a test that separates your bugs from expected drops**

*Topic:* preserved thinking on the Claude API, on models such as `claude-opus-5-6` and `claude-haiku-5-5`. The prefix check verifies that the content before a thinking block is unchanged since Claude produced the block. With the beta header `thinking-binding-controls-2026-08-01`, the response's `input_transformations` array reports dropped blocks, each with a `reason`.

*Key point:* thinking can be dropped for reasons that have nothing to do with your code.

- `model_binding_mismatch` appears when the model handling the request can't read blocks from the model that produced them. The right response is to keep sending the whole conversation.
- `organization_binding_mismatch` appears when another account produced the block.
- `prefix_binding_mismatch` is the reason that points to a change you made.

*Consequence:* a test that demands an empty array is wrong. Once a session switches models, entries with the first two reasons are expected, and that test would fail on correct code. Filter on the third reason.

*The procedure, with the purpose of each step:*

1. From your own code, send the beta header and `thinking.block_binding.prefix_mismatch_behavior` set to `"drop_block"` on each request of a session, to a model with preserved thinking. The response then lists every invalid block instead of stopping at the first.
2. Confirm that the first response has a `thinking` block. A session without thinking proves nothing.
3. Fail only on reason `prefix_binding_mismatch`. This keeps model switches from raising false alarms.
4. Change something on purpose, such as adding a `system` prompt to the third request only. A test earns trust once you have seen it fail.
5. Check that `input_transformations` lists the thinking blocks positioned after the change.

*Discussion question:* a session moves to a different model, and the only entries carry `model_binding_mismatch`. Does the test fail? It does not, under step 3.